**Q: If PayPal rate-limits the dispute fetch, the review-reputation skill in Anthropic's Small Business plugin just retries in the background until it goes through, yes?**

No, silent retries are ruled out. The skill fetches PayPal disputes opened in the reporting window and notes that PayPal throttles aggressively on wide date windows. On the first rate-limit error, Claude is told to stop fetching, write this line in the Sources block that ends the report, and continue with the rest of the run:

```
PayPal: rate-limited — not included
```

Instead of trying again without saying so, the review-reputation skill has Claude suggest a narrower date window to the owner.